# Worked Example: Sizing a Product Description Job for the Message Batches API

An online store wants Claude to write descriptions for 250,000 products. Nobody needs the text right away, the volume is high, and the team wants to keep spending low. Bulk content generation of this kind is a standard use of the Message Batches API, Claude Platform's feature for processing many Messages API requests asynchronously.

**Step 1: count the batches.** One Message Batch holds at most 100,000 Message requests or 256 MB, and whichever limit is reached first applies. By count alone, 250,000 requests need at least three batches, for example 100,000, 100,000 and 50,000.

**Step 2: check the size.** Suppose the requests average 4 KB each. A set of 100,000 would come to roughly 400 MB, which is over the 256 MB cap. Size is therefore the binding limit, and about 1,000 MB of requests needs at least four batches. Five batches of 50,000 requests, about 200 MB each, stay under both caps.

**Step 3: account for rate limits.** The Message Batches API rate limits cover two things: HTTP requests to the Batches API, and the number of requests within a batch waiting to be processed. Current demand and the team's own request volume can also slow processing, in which case more requests might expire after 24 hours.

**Step 4: leave budget headroom.** The spend limit configured for the Workspace in the Claude Console might not hold exactly. High throughput and concurrent processing mean that batches might go slightly over it, so the team allows a margin in its budget.